**Ad-hoc HTML pages and Claude eval inputs**

An ad-hoc HTML page is one written by hand to display an eval's cases, and it is the wrong tool for reviewing a Claude app's eval inputs. Those inputs come from transcripts, support tickets and logs, which makes their text untrusted. Interpolating that text into self-written HTML is how a `<script>` inside a support ticket ends up running in the browser of the person reviewing the cases.